**Five Mistaken Beliefs About the Claude SDK Tool Runner**

The tool runner is a beta SDK helper that drives the tool-calling loop on the Claude Messages API. These assumptions about it lead to bugs or wasted work.

*"The intervention hooks are fields in the API request."* Error interception, result modification, retries, and take-over are helper features of the SDKs. They aren't separate API parameters.

*"A truncated reply forces me into a manual loop."* The runner allows retries and parameter changes per turn. Raise `max_tokens` and run the cut-off turn again. To cap the loop as a whole, set `max_iterations`.

*"The runner can handle any kind of tool."* Async tools are excluded. An async tool is a slow call that gets an immediate answer of `status: "running"`, and an agent that uses one needs a loop written by hand.

*"If I send my own `tool_result`, the function never executes."* Sending the assistant message and a result for every call yourself is called a take-over, and its effect depends on the language. Python and C# still run the function afterward, and Go offers no take-over. In those SDKs an approval check belongs inside the tool function, which returns a "user declined" result in place of doing the work.

*"The runner's client-side compaction option is still there."* That option, which condensed long conversations from the client, is gone from Python SDK 1.0.0 and from the TypeScript and Ruby releases that send API version `2026-10-21`. Use server-side compaction (beta `compact-2026-01-12`) or on-demand compaction before the next turn (beta `compact-2026-09-04`).